**Agreeing on a version and discovering capabilities without an MCP handshake**

In stateless MCP (Model Context Protocol), a client does not open with a setup exchange before doing work. Each request states its protocol version itself, using `MCP-Protocol-Version` headers and fields in `_meta`. A client that wants to learn a server's capabilities calls `server/discover`. Together these mechanisms take over from the handshake made of `initialize` and `notifications/initialized`, which SEP-2575 eliminates. That Standards Track proposal dates from 2025-06-18 and shows the design as finalized; readers building an implementation should rely on the current specification for anything changed afterward.